A multimodel strategy on Claude Platform is an application design that pairs a lower-cost model with a frontier model, meaning a model at the high end of capability. The workload is shared between the two models, so no single Claude model carries every part of the job. This pairing is an alternative to picking one model and routing all work through it. Two arrangements of the pair are common: an executor that escalates hard decisions to an advisor, and an orchestrator that delegates bulk work to lower-cost workers.